**If nobody reviews the agent's reply, what catches its mistakes?**

*Honest worry from someone who came from human QA. My Claude Managed Agents bot answers warranty questions one by one, and I was told to skip reviewer agents. That feels like shipping without a net.*

The agent does its own review inside the turn. For a one-question-at-a-time Managed Agent (beta), start with its inputs: give it the documents and tools the questions require, such as the actual warranty terms. Then add an instruction to its `system` prompt telling it to check its own work before it replies, for example, "Before replying, check your answer against the warranty documents." Raising the model's effort above its default is a further lever. Checker agents are discouraged because each extra pass multiplies the cost of every answer.